**Design note: internal wiki extension for Claude Desktop**

**Context.** Our company is a Claude Enterprise organization, and engineers want Claude Desktop to reach the wiki behind our firewall. We will ship a local MCP server as an MCP Bundle (MCPB), a `.mcpb` zip archive that holds the server and its `manifest.json`.

**Authoring.** The `modelcontextprotocol/mcpb` GitHub repository is our reference. Its MCPB Manifest Spec (`MANIFEST.md`) defines the full schema with all fields, its `examples` directory has real-world manifests to model ours on, and `CLI.md` is the command reference for the MCPB CLI.

**Rollout.** Team and Enterprise organizations have controls for desktop extensions, among them uploads, the allowlist and device keys. We plan to upload the extension for the organization and to limit which extensions members install.

**What engineers will see.** Installing an `.mcpb` file opens an installation UI regardless of the method used to start it. In that UI the engineer looks over the extension details and permissions, fills in required settings, grants permissions and finishes the install. Our onboarding page should list the values to enter and explain each permission.

**Escalation.** The maintainers will route problems by type. Bug reports and feature requests about MCPB are filed as GitHub issues on `modelcontextprotocol/mcpb`. Questions about the protocol belong in the MCP specification repo, `modelcontextprotocol/modelcontextprotocol`. General trouble with Claude Desktop goes to Claude support.

**Before release.** We will review the testing and best-practices guidance in the MCPB README, then test on both macOS and Windows.